**Q: Zoom plugin, meeting details with events: which webhook events do I subscribe to?**

Four of them. The "Meeting Details with Event Subscription" guide, in the partner-built Zoom plugin in the `anthropics/knowledge-work-plugins` repository, has you select these Zoom webhook events:

- `meeting.started`
- `meeting.ended`
- `meeting.participant_joined`
- `meeting.participant_left`

Two of the events mark the start and end of the meeting, and the other two report participants arriving and leaving. The guide subscribes to all four during its one-time setup phase. In the Zoom Marketplace portal, you tick them when adding an event subscription, then save and activate it so that your endpoint receives them.